A support engineer at a logistics company gets a screenshot from a colleague whose Claude Code session behaves differently from everyone else's. The colleague launches it through a shell alias and isn't sure whether the alias or company policy is responsible.

The `/status` command answers both questions. On its **Status** tab, the `Setting sources` line lists the settings sources in use. Anything the alias passes through the `--settings` flag is labelled `Command line arguments`. A launch like this one produces that entry:

```bash
claude --settings '{"model": "claude-opus-5-5"}'
```

Managed settings are the ones an organization deploys to its users. When they are in effect, their entry on the same line adds, in parentheses, how they reached the machine. The engineer can therefore ask for one `/status` screenshot and see whether flag-supplied settings, organization policy or both are in play.